A vendor's command-line deploy tool exits immediately inside an agent's sandbox, complaining that the API key is malformed. No request has gone out yet, and the same key works on the developer's laptop.

The key is stored in a Claude Managed Agents vault as an `environment_variable` credential. With this type, the real secret is never placed in the sandbox. The variable holds an opaque placeholder, and Anthropic-side proxies put in the real value at egress, after a request has left for one of the credential's allowed hosts.

A client that validates the credential's format locally, such as a CLI checking that the key starts with `sk-`, inspects the placeholder and may fail at startup. A rejection before any network call points to this cause. When vault credentials don't fit, a custom tool is the alternative: the developer's application holds the key, runs an allowed `agent.custom_tool_use` call and returns `user.custom_tool_result`.